Batch cancellation in Claude's Message Batches API applies to a Message Batch that is currently processing. The cancel endpoint takes the batch ID and returns the batch object. Its `processing_status` reads `canceling`, because cancellation is not finalized immediately. In the Python SDK:

```python
import anthropic

client = anthropic.Anthropic()

message_batch = client.messages.batches.cancel(
    "msgbatch_01HkcTjaV5uDC8jWR4ZsDV8d",
)
print(message_batch.processing_status)
```